After adding an approval pop-up to a veterinary clinic's supply-reordering agent, the developer expected a question or two per day. The receptionist now gets one for each click and each typed field.

The pop-up is wired to `confirm` in the Claude Python SDK's browser toolset (beta; TypeScript works the same way). The SDK calls `confirm` before every call that is about to run, whichever member it uses, and doesn't limit it to `javascript_exec` and `file_upload`. Choosing what deserves a person's attention is the callable's job:

```python
GATED = {"javascript_exec", "file_upload"}

def confirm(context):
    name = context.member
    if name not in GATED:
        return True
    return ask_user(f"Allow {name} on {shown(context.tab_url)}?\n"
                    f"{shown(context.input.to_dict())}")
```

Here `ask_user()` is the clinic's pop-up and `shown()` escapes characters outside printable ASCII. Removing `confirm` goes to the other extreme: nothing is asked before calls run. Placing an order uses ordinary members like `left_click`, so gating orders means adding those names.